An accountant at a software company in Osaka is preparing notes for the finance team about the company's use of Claude in Amazon Bedrock. A colleague asks when Anthropic will be registered for Japan's consumption tax, and the accountant had pencilled in a fixed date based on a guess.

For Japanese customers using Claude in Amazon Bedrock, the timing depends on a condition rather than a set date. Anthropic will register for Japanese Consumption Tax once it becomes a Japanese Consumption Taxpayer, which happens by exceeding the legal thresholds. The earliest this can apply is FY2026. The accountant replaces the guessed date with that wording: registration follows Anthropic exceeding the legal thresholds, at the earliest as of FY2026, and FY2026 is a lower bound rather than a confirmed start.